The four hard-to-undo settings in a Claude Enterprise rollout are domain claiming, organization topology, group structure, and data retention. Organization topology means how many organizations the company runs. These four need extra care for the rollout to go smoothly: domain claiming cannot be reversed once on, topology changes force re-provisioning, group mapping changes shift members' access, and conversations deleted under a shorter retention window do not come back.